# A project timeline: automating Zoom meetings and recordings

Suppose a developer wants a server that schedules team meetings and downloads their recordings. This timeline shows how `build-zoom-rest-api-app`, the Zoom REST API reference skill in the partner-built Zoom plugin of Anthropic's knowledge-work-plugins repository, supports each stage.

**Stage 1, reading.** The newcomer path starts with API Architecture (base and regional URLs, the `me` keyword, ID vs UUID, time formats) and Authentication Flows (Server-to-Server, User, PKCE and Device Code OAuth). Next is Meeting URLs vs Meeting SDK, which warns against mixing `join_url` with the Meeting SDK. Meeting Lifecycle (Create → Update → Start → End → Delete with webhooks) and Rate Limiting Strategy (plan tiers, per-user limits, retry patterns) finish the path.

**Stage 2, listing users.** The skill's paginated example is a GET request carrying an OAuth access token:

```bash
curl "https://api.zoom.us/v2/users?page_size=300&status=active" \
  -H "Authorization: Bearer ACCESS_TOKEN"
```

**Stage 3, describing the meeting.** The sample create-meeting body supplies `topic`, `type`, `start_time` (written like `2025-03-15T10:00:00Z`), `duration`, and a `settings` object holding `join_before_host` and `waiting_room`.

**Stage 4, reacting to events.** Webhooks are Zoom's real-time event notifications, and two examples build on them. Webhook Server is an Express.js server with CRC validation, and Recording Pipeline auto-downloads recordings via webhook events.

**Stage 5, fixing failures.** Preflight checks in the 5-Minute Runbook (`RUNBOOK.md`) come first. A 401 Unauthorized leads to Authentication Flows for a check of token expiry and scopes, while a 429 Too Many Requests leads to Rate Limiting Strategy. Token or scope failures go to the Token + Scope Playbook, and webhooks that never arrive go to the Webhook Server example.